**Q: Is it actually worth an afternoon to clean up old system prompts for Claude Opus 5? Any numbers?**

Anthropic measured gains in both cost and quality. A prompt audit means reviewing a prompt against the model you now run and removing patterns written for an older one. In a support-desk evaluation of 44 tickets, auditing prompts written for Claude Opus 4.8 lowered the cost per ticket on Claude Opus 5 by 14%, compared with the same prompts before the audit. The share of tickets that Claude Opus 5 resolved correctly went from 92% to 97%. That accuracy improvement has a 95% confidence interval of 3 to 8 points, so the whole interval sits above zero.